**Q: My Claude Code mod queued a prompt with `$.prompt.submit`, I pressed Esc, and the prompt never ran. Does it come back later?**

No. When the user stops a running turn, Claude Code drops whatever your mod still had in the queue. A queued prompt resolves with `{ drop: 'the prompt was removed from the queue before it ran' }`. A queued command from `$.command.run` rejects instead, and the error message includes `the command was removed from the queue before it ran`, so catch it.

Nothing repeats either call for you. Keep the arguments and make the call again from a `turn.complete` hook after the user's next input. That hook can also fire before the input arrives. A retry made then is refused with `the session was stopped and nobody has sent input since`, so keep the arguments for a later `turn.complete`.